**After a no-gap cutover of my Claude Enterprise MCP tunnel, will I be typing `-p` with that timestamped project name forever?**

No. The final step writes the new project's name to `.env` as `COMPOSE_PROJECT_NAME`, and `docker compose ps` then lists the new project's containers. The same command stops the first project's tunnel client and removes that project.

Run it once the new Docker Compose project has passed its proxy, tunnel client and tool-call checks. Use the same shell and deployment directory, where `OLD` and `NEW` hold the two project names:

```bash
docker compose -p "${OLD:?}" stop tunnel-client && docker compose -p "${OLD:?}" down &&
  sed -i."${NEW:?}" '/^COMPOSE_PROJECT_NAME=/d' .env && rm ".env.$NEW" &&
  printf '\nCOMPOSE_PROJECT_NAME=%s\n' "$NEW" >> .env && unset OLD NEW
```

A stopping tunnel client gives open calls up to 60 seconds to end.